**`outputSchema` on an MCP tool**

`outputSchema` is an optional JSON Schema that a tool in the Model Context Protocol (MCP) can declare to describe its structured results. A tool may include it but is not obliged to. When it is present, the MCP specification asks clients to validate the `structuredContent` of the tool's result against it. The root of an `outputSchema` may be any JSON Schema, not only an object; an array-rooted schema is a feature of the 2026-07-28 revision.